# Questions and Answers: Nulls and Absent Fields in Workflow Run Events

Developers who model the dynamic workflow events of Claude Managed Agents (beta) need to know which values can be empty. A workflow run is a multi-agent job started by the session's agent, and a client observes it through events.

**Can `workflow_run_id` be typed as a required string everywhere?**
No. All seven events have the field (`workflow_run.created`, `workflow_run.status_running`, `workflow_run.status_idle`, `workflow_run.status_ended`, `workflow_run.error`, `workflow_run.phase_started`, `workflow_run.phase_ended`), but `workflow_run.error` sets it to `null` when no run was created. That event covers two cases: an error in a run, and a start the server refused. Its `error` object holds `type` and `message`, matching the fields of `result.error` on an ended run.

**What does `workflow_run.created` contain, and what can be empty?**
It holds an id beginning with `wrun_`, the run's `name`, its `description` and `phases`. The name comes from the model or is assigned by the server. The description is `null` when the workflow gives none. Expect a status event next.

**What is in `phases`?**
The phases that the workflow declares, where each entry has an `id`, a `name` and a `description`. The list can be empty.

**Where is the name on `workflow_run.phase_started`?**
There isn't one. The payload is `workflow_run_id` and `workflow_run_phase_id`. Today that id always equals an `id` in `phases`, so look the name up there and display the id when the lookup fails.

**Does `workflow_run.status_idle` include a pause reason?**
It does not. The event, whose payload is `workflow_run_id`, says only that the run entered the paused state named `idle`, for example at the session budget. A pause after an interrupt might not produce the event at all.